**My tool calls an API that gives back a plain list, and I've been wrapping it in an object just to satisfy MCP. It feels silly. Can I return the list as it is?**

With the TypeScript SDK reference implementation of SEP-2106 (the Model Context Protocol proposal created on 2026-01-06), you can. The `structuredContent` field, which carries a tool's structured result, accepts any JSON value there: an object, an array or a primitive. It was previously typed `{ [key: string]: unknown }`, which forced the wrapper.

One obligation comes with it. A server returning an array or primitive in `structuredContent` must also emit a `TextContent` block containing the serialized JSON. Older clients may reject non-object `structuredContent`, and they can fall back to that text. SEP-2106 is a Final, historical record; the current MCP specification is authoritative.